The `async_tools` field takes an object as its value when a Claude Managed Agents (beta) session is created. Giving it `{"type": "enabled"}` switches on async tools, which let the agent keep working and respond to messages while its tool calls run.

```json
{"async_tools": {"type": "enabled"}}
```

Java and PHP name the field `asyncTools`, and C# and Go name it `AsyncTools`. Enabling it also changes how the client answers tool calls.